**Q: I'm new to srt-proxy and using `--parent-proxy`. When the upstream proxy says no, or the destination just hangs, what does my client get back?**

Both cases produce a response. Under `--parent-proxy`, which routes allowed requests through another proxy in a CONNECT tunnel, Anthropic Sandbox Runtime's `srt-proxy` tells the client when the parent refuses. The response quotes the parent's status line twice: in its own status line and in its body. A silent destination is given up on after a limit. When the host takes over 30 seconds for the TLS handshake in an open tunnel, the request gets a 502.